# What the `pia-generation` Skill Produces

A Privacy Impact Assessment (PIA) is, in the words of the `pia-generation` skill, "a conversation with the product team, captured." The questions in that conversation are what data, why, how long, who sees it and what could go wrong. The skill belongs to the privacy-legal plugin in Anthropic's GitHub repository anthropics/claude-for-legal. It gives the conversation a structure and writes up the result for a new feature, product or processing activity.

The write-up follows the team's house format. During the plugin's cold-start, a first-run interview, the team supplies one PIA it is happy with, called the seed PIA, and the skill uses the structure learned from that document.

The workflow begins by loading the PIA house style from `~/.claude/plugins/config/claude-for-legal/privacy-legal/CLAUDE.md`. House style covers four things: trigger, structure, depth and sign-off. Next comes a check on whether a PIA is actually needed, followed by an intake of questions for the product team. The PIA is then written in house format, including a check for consistency with the privacy policy. The output carries a list of conditions with named owners and is routed for sign-off.

One limit applies to the whole analysis. The skill assumes the jurisdictional scope specified in the user's configuration, and it warns that privacy rules, assessment triggers and lawful bases vary materially by jurisdiction, contrasting GDPR with state consumer privacy laws and with sectoral rules. Where the processing activity, the controller or the affected data subjects fall under a different jurisdiction, the analysis may not apply as written.